Hundreds of plain tool calls are scattered through the MCP host that Olivia inherited. Hearing that the protocol is gaining a way to poll long jobs, she starts estimating how long a full rewrite of those calls would take.

SEP-1686 (Tasks), the Model Context Protocol proposal created 2025-10-20, does not alter basic request semantics, so the existing form keeps working:

```typescript
const result = await client.callTool(
  {
    name: "analyze_dataset",
    arguments: { dataset: "large_file.csv" },
  },
  CallToolResultSchema,
);
```

In the proposal's non-normative TypeScript pseudocode, written against the v1 SDKs, `callTool` is refactored to reuse `beginCallTool`, a new low-level method that starts the call and returns a `PendingRequest`:

```typescript
const request = await this.beginCallTool(params, resultSchema);
return request.result();
```

Under this design Olivia's calls stay as written. The proposal records the experimental tasks feature in the `2025-11-25` specification; the current specification is authoritative.